**Claude Code fullscreen, leftover and misplaced text. Fix? Need it for both Mac and PowerShell.**

Set `CLAUDE_CODE_ALT_SCREEN_FULL_REPAINT=1` before you start Claude Code. Fullscreen rendering, a research preview, normally transmits just the cells that differ from the previous frame, and some terminals mishandle those updates. With the variable set, Claude Code redraws every cell on every frame instead.

For macOS or Linux, put the variable in front of the command:

```bash
CLAUDE_CODE_ALT_SCREEN_FULL_REPAINT=1 claude
```

In Windows PowerShell, assign it first and then launch:

```powershell
$env:CLAUDE_CODE_ALT_SCREEN_FULL_REPAINT = "1"
claude
```

The stale fragments are most common in Windows Terminal and other ConPTY-backed hosts.